Order matters in code that sends `thread` itself on the Claude Messages API (message threads, beta): call first, record second. Recovery requests send `history + new_messages`, so messages added to `history` before a failed call would be sent twice. Once a reply arrives and is not a refusal, the Python pattern stores the new messages, stores `reply.content` under the assistant role, and keeps `reply.id` as the next `previous_message_id`.

```python
# runs only after the request succeeded
history.extend(new_messages)
history.append({"role": "assistant", "content": reply.content})
previous_id = reply.id
return reply
```